Two contractors share one repository. On Dae-jung's laptop, a Claude Code hook runs after both edits and new files. On Ilse's laptop, with an older install, the same hook never runs. The shared settings use this `matcher`, the string that selects which tools trigger a hook:

```json
"matcher": "Edit,Write"
```

The version gap explains it. From Claude Code v2.1.191 on, a comma separates tool names exactly as `|` does, so `"Edit,Write"` and `"Edit|Write"` cover the same tools. Releases before v2.1.191 passed a comma through to regex evaluation, and the matcher never matched.

Ilse can upgrade, or the pair can switch the separator to the pipe, which is the right choice for anyone not yet on v2.1.191:

```json
"matcher": "Edit|Write"
```

Either way, the tool names stay together in a single string.